**We already have a Deepgram key. How does the Zoom plugin's RTMS example set up the Deepgram side, and which model does it pick?**

The Deepgram example in the RTMS skill of the Zoom plugin (anthropics/knowledge-work-plugins) imports `createClient` from `@deepgram/sdk` and reads the key from the `DEEPGRAM_API_KEY` environment variable. Inside the RTMS webhook handler it opens a live transcription connection using the `nova-2` model, English, smart formatting and punctuation:

```javascript
import { createClient } from "@deepgram/sdk";

const deepgram = createClient(process.env.DEEPGRAM_API_KEY);

const connection = deepgram.listen.live({
  model: "nova-2",
  language: "en",
  smart_format: true,
  punctuate: true,
});
```

The Deepgram client is created once, outside the handler, while the live connection is opened for each RTMS start event.